When the task files for a pitch deck contain no company logo, the user is meant to see the flag "[LOGO NOT PROVIDED - please supply company logo]". For tabular data, text separated by pipes or tabs is never acceptable, and an actual PowerPoint table object has to be built. Arrows and shapes follow the same principle and are made as PowerPoint objects. These instructions to Claude belong to Phase 3, template population, of the pitch-deck skill in Anthropic's anthropics/financial-services repository.